**Q: I remember the `ant` CLI gaining the ability to delete Admin API keys in mid-December 2026. After upgrading, I can't find it. What happened?**

Your memory is correct, but the ability was later taken out. Version 2.20.0 of Anthropic's `ant` CLI (2026-12-14) added reading, updating and deleting Admin API keys. It also added listing Admin API keys, filtering the API key list by type and by principal, and the `key_type` field. One week later, version 2.23.0 (2026-12-21) removed the endpoint that deletes Admin API keys. That removal named only the delete endpoint. A script written against 2.20.0 that deletes Admin API keys depends on something that 2.23.0 dropped.